Reliable knowledge cutoff is Claude Platform's term for the date through which a model's knowledge is most extensive and reliable. It is listed separately from the training data cutoff. For Claude Sonnet 5 the two entries match, since each one is January 2026. Both fall before the model's release date of June 30, 2026, so the release date should not be read as the reach of its knowledge.